An engineer at an appointment reminder service reasons this way: "Our organization can use its own encryption keys, so Anthropic can call a URL of ours when a key fails." The organization also has HIPAA readiness enabled.

That setting changes the answer. The feature in question is organization webhooks, a beta on the Claude API (header `webhooks-2026-10-07`) that delivers events about an organization to a registered URL. Access follows an ordered list of cases, and the first case that fits applies:

1. HIPAA readiness is enabled: the organization can't use organization webhooks.
2. The organization can use customer-managed encryption keys: it has them.
3. Any other organization: it contacts its Anthropic account team to request access.

The reminder service matches case 1, so case 2 is never reached. Being able to use customer-managed encryption keys doesn't give it organization webhooks.